# Grading Rubric for Generated Anthropic Terraform Code

When a coding assistant drafts configuration for the beta `anthropics/anthropic` provider, a reviewer can grade the draft on four criteria.

**A. Arguments are traceable.** A draft passes when each argument appears on that resource's Terraform Registry page or in `docs/resources/` of the provider's repository. It fails when fields were lifted from a Claude API request body, whose shape can differ from the resource's. The repository's `examples/` directory has working configurations to compare against.

**B. Agent tools are keyed by type.** An entry in a Managed Agents agent's `tools` looks like `{ agent_toolset_20260401 = {} }`. For an Amazon Bedrock agent that should use a memory store, `tools` also contains `{ memory_toolset_20261030 = {} }`.

**C. Modules declare the provider.** Each child module that uses it carries this block, leaving `version` to the root:

```hcl
terraform {
  required_providers {
    anthropic = {
      source = "anthropics/anthropic"
    }
  }
}
```

An omission shows up quickly: `terraform init` tries `hashicorp/anthropic` and stops.

**D. Cloud blocks have the right arguments.**

| Target | Set | Refused |
|---|---|---|
| Claude Platform on AWS | `platform = "aws"`, `aws_region`, `aws_account_id`, `workspace_id` | `organization_id`, `profile` |
| Claude Models on Google Cloud (Anthropic managed) | `platform = "google_cloud"`, `google_cloud_project`, `workspace_id` | `organization_id`, `profile` |

On these two targets the provider authenticates with the cloud's credentials instead of Claude API credentials. Fewer resources are available there too, so the reviewer confirms in the Terraform provider docs that each resource in the draft is offered on the chosen platform.